Lena's job for editing encryption key records logs nothing but "request failed: 400" or "request failed: 403", and her on-call teammates cannot tell one failure from another.

The Claude API's Update External Key endpoint (`POST /v1/organizations/external_keys/{external_key_id}`) gives a more specific signal in the response body, at `error.details.error_code`. Two codes are defined for this method:

- `external_key_in_workspace_policy`, returned with HTTP status 400
- `sandbox_egress_restricted`, returned with HTTP status 403

Lena changes the job to parse the body of a failed response and record the value of `error.details.error_code` beside the status. She also keeps a fallback branch, because this endpoint, like any Claude API method, can return the general HTTP errors in addition to these two codes.